**One configuration for Macs, Linux machines and PCs**

Noor's architecture studio has designers on Macs, a few Linux workstations and accountants on Windows. She wants a single Claude Desktop on 3P configuration for all of them, but the program that fetches inference tokens sits at a different location on the PCs.

That program is a credential helper, and the configuration can hold two paths for it. Noor sets `inferenceCredentialHelper` to the macOS and Linux path and `inferenceCredentialHelperWindows` to the Windows path:

```json
{
  "inferenceCredentialHelper": "/opt/corp/bin/corp-cred-helper",
  "inferenceCredentialHelperWindows": "C:\\Program Files\\Corp\\cred-helper.exe"
}
```

Windows devices run `C:\Program Files\Corp\cred-helper.exe` with the same arguments, timeout, cache time, and environment variables as the main helper. The macOS and Linux devices ignore the Windows key. On every device, the helper belongs in a folder that only administrators can change.